A two-person startup selling language lessons has signed up with Checkout.com. One founder, Dele, has to get the payment setup working. The other, Mina, will field the questions about individual payments once customers arrive. Neither wants to learn a query syntax, and both would rather ask in ordinary sentences.

The Checkout.com plugin in the Claude marketplace addresses both jobs. Its listing, which calls it the Checkout.com MCP, says that it "provides direct access to the documentation, guidance, and operational tools for onboarding and investigating payments in natural language."

By that description, Dele's onboarding work and Mina's payment investigations draw on the same three resources: documentation, guidance and operational tools. Each of them reaches those resources by asking in natural language after adding the plugin through its "Add to Claude" link.